Every time a new engineer joins, Samuel sends a note explaining how to open a text file and paste in the address of the team's issue tracker so that his local Claude Desktop tool can find it. People mistype it, and he has started sketching a small preferences window of his own.

He can skip building that window. His tool ships as an MCP Bundle (`.mcpb`), a zip archive that contains a local MCP server and a `manifest.json`. When the manifest defines a `user_config` section, Claude Desktop automatically generates a settings UI for the extension. Samuel declares the tracker address in `user_config`, following the schema under user configuration in the MCPB Manifest Spec, and rebuilds with `mcpb pack`. Each engineer then configures required settings in the installation UI that opens when the `.mcpb` file is installed.